Halfway through logging in on her first day, Renee, a benefits caseworker, took a phone call. When she returned to her browser ten minutes later, it told her the code had expired, and she wondered whether her new account was broken.

The delay explains what she saw. During sign-in to Claude for Government, Claude Desktop stops waiting after about five minutes. Past that point the sign-in times out, or the browser reports that the code expired.

Renee only needs to begin again. She goes back to Claude Desktop and chooses **Sign in with your organization**, which opens sign-in in the computer's default browser. Starting over issues a fresh code, so the old one no longer matters. This time she finishes the browser steps within about five minutes, while the app is still waiting.